Owen built an MCP tool that draws charts. When he saves its result to a file, he gets a JSON document, and he wants a picture he can open. The MCP Inspector CLI handles this with `--output-format raw`, used alongside `--output <path>`:

```bash
mcp-inspector --cli <server> --method tools/call --tool-name render_chart \
  --output chart.png --output-format raw
```

`<server>` is his server target. In raw form, the CLI writes the decoded bytes of a single image, audio or blob block, so `chart.png` is a viewable file. For a text result it writes the text of the text blocks. The default, `--output-format json`, is what produced the pretty-printed whole result he saw first. Raw form is available for just two methods, `tools/call` and `resources/read`.